On-demand compaction is a Claude API beta, `compact-2026-09-04`, in which the server summarizes earlier messages when the application asks for it. It is the append-only form of background compaction and keep-tail compaction (summarizing old turns while keeping the recent ones). On models with preserved thinking, the thinking blocks in the kept turns stay valid. A request asks for it with this field:

```json
"compaction": {"type": "summarize"}
```

Which models support this append-only form differs by platform.